The Plugins API left beta on December 14, 2026 and was intended for Claude Enterprise organizations. It supported three jobs. An organization could take inventory of its plugins, publish new plugin versions from its own pipelines, and control who can use each plugin. From that date the `ce-plugins-2026-09-01` beta header was no longer required, though a request without it had to include a valid `anthropic-version` header.